# Reference lists: landscape and positioning terms in the competitive-brief skill

Four lists from the `competitive-brief` skill, found in the product-management plugin of Anthropic's knowledge-work-plugins repository, describe where competitors stand, what they say, where openings lie and what to watch.

**Landscape map axes.** A landscape map positions competitors on meaningful dimensions. Horizontal vs vertical separates general-purpose products from industry-specific ones. Breadth vs depth separates suites from point solutions. Simple vs powerful describes product complexity, SMB vs enterprise describes market segment focus, and self-serve vs sales-led describes the go-to-market approach. The axes to choose are those that expose strategic positioning differences relevant to your market; according to the skill, "The right axes make competitive dynamics visible."

**Message architecture levels.** These describe how a competitor communicates value.

1. Category is the kind of product claimed, for example a collaboration platform or CRM.
2. Differentiator is what makes the product different within its category, for example being developer-first or AI-powered.
3. Value Proposition is the promised outcome, for example shipping products faster.
4. Proof Points are the supporting evidence: customer logos, metrics, awards and case studies.

**Positioning gaps and opportunities.** Unclaimed positions are value propositions that buyers care about and no competitor owns. Crowded positions are claims made by every competitor that have lost their meaning. Emerging positions are new value propositions arising from market changes like AI, remote work or compliance. Vulnerable positions are claims a competitor makes without being able to deliver on them fully.

**Monitoring signals.** Over time, the skill tracks partnership announcements, funding rounds and acquisitions, pricing and packaging changes, analyst and review coverage, and product launches and feature releases seen in changelogs, blog posts and press releases. It also follows customer wins and losses, your own above all, and key hires and job postings, which signal strategic direction.